Order of creation matters in Claude Managed Agents (beta). A developer first needs an agent and an environment, each made separately, and only with both IDs in hand can they create the thing that joins them. That thing is the session: the agent instantiated within the environment, holding its conversation history over many interactions. In the Python SDK, the two IDs go to `client.beta.sessions.create` under the parameter names `agent` and `environment_id`, and a session requires both of them.